**I've got a folder with far more notes than I'd ever paste into a chat. Can clinical-note-extract cope with that, or is there a ceiling somewhere?**

The workflow path has a ceiling, and a separate runner handles larger corpora. In clinical-note-extract, a skill in Anthropic's experimental Claude for Healthcare plugin, note text rides inline in the workflow's `args`. That path tops out at a few dozen notes per call, bounded by how much text the orchestrator can emit.

The runner, `batch.ts`, takes a notes directory, a schema file and an optional output file:

```
bun <skill-dir>/scripts/batch.ts <notes-dir> <schema.json> [out.jsonl]
NE_CONCURRENCY=12 NE_MODEL=sonnet bun .../batch.ts ./notes ./schema.json records.jsonl
```

The second line configures it through the environment variables `NE_CONCURRENCY=12` and `NE_MODEL=sonnet`.